**I was going to give every developer in our "backend" workspace on Claude Platform their own monthly spending ceiling. I can't find the option. Am I missing a permission?**

Permissions aren't the cause. Per-user monthly spend limits are supported only in the Claude Code workspace, so neither "backend" nor the default workspace offers them.

The Claude Code workspace is the one Anthropic creates automatically when a member of your organization first signs in to Claude Code with a Claude Console account. Each member who signs in is added to it and receives a per-user API key there. For "backend", you can assign resource limits to the workspace, but a monthly spend limit for each individual user isn't available.